Attestation comments on the Security posture page stay out of the Activity Feed of Anthropic's Compliance API. An `org_security_control_attestation_updated` activity includes neither the comment nor any mark that one exists. Changing a comment takes a new save of the attestation, and the feed treats it like any other same-value save. That means an `action` of `renewed`, or possibly `changed` for an activity created on or before October 23, 2026 (UTC).